**The Claude Tag credential store**

The credential store holds the credentials you provision for Claude Tag, Claude's Slack product. It is separate from Agent Proxy, the network layer between the session sandbox and any external host, so the proxy itself is not where credentials are kept. When an outbound request matches a rule, Agent Proxy retrieves the credential from the store and injects it at request time, at the boundary and outside the sandbox.